Not every workload runs on Opus, so a developer may ask which other Claude API models can receive prioritized handling on the Messages API. There are three: `claude-haiku-4-5-20251001` (Claude Haiku 4.5), `claude-sonnet-4-6` (Claude Sonnet 4.6), and `claude-fable-5` (Claude Fable 5). Prioritized handling means Priority Tier, which needs an existing commitment of a kind Anthropic has stopped selling. Together with four Opus versions, these models support the legacy service tiers feature.